Webhook events named `push`, `release`, `status`, `check_run`, `check_suite`, `merge_group`, `issue_comment`, `pull_request`, `pull_request_review`, `pull_request_review_comment`, and `pull_request_review_thread` make up one subscription list on a GitHub Enterprise Server instance. It belongs to the GitHub App that Claude Code's guided setup creates for Team and Enterprise organizations. Where `merge_group` isn't offered by the instance, the app is made through manual setup without it or the Merge queues permission.